Picture an automated job that reports usage and cost for a Claude Console organization and now runs cleanly on a newly created key. The previous key is ready for deletion. The Console's **API keys** page lists Developer API keys, the ones that call Claude, so that isn't the place to look. The previous key is a Console Admin API key, and you delete it in the Claude Console on the Admin keys page: https://platform.claude.com/keys/admin-keys.